**`auth.mcp_oauth.refresh`**

`auth.mcp_oauth.refresh` holds a vault credential's refresh token configuration, if the credential supports token refresh, in the `anthropic_beta_vault_credential` data source of the Anthropic Terraform provider (public beta). `client_id` is the OAuth client ID used when refreshing the access token. `resource` is the OAuth resource indicator, and `scope` is the OAuth scope for the refresh request. `token_endpoint`, marked Sensitive, is the token endpoint URL used to refresh the access token. The fifth attribute is the nested `token_endpoint_auth`.

```
auth.mcp_oauth.refresh
  client_id           (String)
  resource            (String)
  scope               (String)
  token_endpoint      (String, Sensitive)
  token_endpoint_auth (Attributes)
```